Finding out what the Bitsight API offers can be done from a Claude conversation: the available API groups can be listed, operations can be listed or searched, and complete OpenAPI schemas can be read. The Bitsight listing in the Claude marketplace groups these actions under "Discover the API", one of the key capabilities of the Bitsight MCP server.